**Q: I ran `/resume` in Claude Code and the session I wanted isn't listed. Did I lose it?**

A likely explanation is that the session belongs to a different directory. Each Claude Code conversation is a session tied to the current directory. The `/resume` command opens a picker, and by default that picker shows only the sessions from the current worktree. A git worktree is a separate directory for an individual branch.

A session that you started in another worktree or another project is therefore missing from the default list. The picker has keyboard shortcuts that widen the list to other worktrees or to other projects, so use those to look for it.